One missing comma cost the author of a subtitle-translation tool twenty minutes. He had been typing JSON request bodies by hand into `curl` commands for the Claude API, and every edit risked another unbalanced brace.

The `ant` CLI, Anthropic's terminal client for the Claude API, removes that chore because it builds the request body itself. It takes the values in either of two ways: from typed flags on the command line, or from YAML passed on stdin (standard input). Files work as input too, in YAML or JSON, so requests he has already saved as JSON remain usable.

With flags, a translation request looks like this:

```bash
ant messages create \
  --model claude-opus-5-6 \
  --max-tokens 1024 \
  --message '{role: user, content: "Translate to Spanish: The train leaves at nine."}'
```

Each flag supplies one part of the request, and `ant` assembles the body that `curl` would have needed written out by hand.